Visitors to Inês's travel site ask an assistant things like "which markets are open this weekend?" The assistant uses web search through the Claude Messages API, and Inês wants the results to suit where each visitor is.

The `web_search_20250305` tool takes an optional `user_location` object, which is used to provide more relevant search results. Its `type` is `"approximate"`. The fields `city`, `region` and `timezone` are optional strings of 1 to 255 characters, and `timezone` is an IANA timezone. The optional `country` field is a two-letter ISO country code of exactly 2 characters, so she sends `"PT"` and not `"Portugal"`.

```json
{
  "type": "web_search_20250305",
  "name": "web_search",
  "user_location": {
    "type": "approximate",
    "city": "Porto",
    "country": "PT",
    "timezone": "Europe/Lisbon"
  }
}
```

She left out `region`, which is allowed because it is optional.